To have Claude Tag show up in new public Slack channels without an invite, for example every channel starting with `inc-`, rely on name matching. The join happens at two moments only: when a matching public channel is created and when one is renamed, and only while Claude Tag is enabled for it. Existing channels and private channels still call for an ordinary invitation. The place to list these name patterns is the **Auto-join channels** table.